The Frontend Design plugin's skill activates automatically when a user asks Claude to build a frontend interface, according to its Claude marketplace listing. The usage instruction is simply to make that kind of request. Three prompts are suggested as things to try: "Create a dashboard for a music streaming app", "Build a landing page for an AI security startup", and "Design a settings panel with dark mode support".